**Q: We've run customer-held keys with other vendors, and there's usually a catch. If we enable our own key for Claude, does everything keep working as before?**

Not entirely. Customer-managed encryption keys (CMEK), which let Anthropic encrypt certain Claude data with a key your organization provisions, come with limitations, and some things in Claude are disabled or changed once the feature is in use.

Read the "Customer-managed encryption keys" page in the Claude API Docs before you enable it. That page covers what is encrypted, what is disabled or changed, and the limitations. It also has setup guides for each cloud provider's key service: AWS KMS, Google Cloud KMS, and Azure Key Vault. CMEK is optional and is offered to eligible organizations on Enterprise plans and the Claude Platform.